**Claude Code 2.0.0: new extension, `/rewind` and `/usage`**

Claude Code 2.0.0 was a release of Anthropic's agentic coding tool that shipped a new native VS Code extension. It also refreshed the look of the entire app, which the changelog calls a "fresh coat of paint throughout the whole app." Two slash commands arrived with it: `/rewind`, which rewinds a conversation in order to undo code changes, and `/usage`, which displays the limits of the user's plan.

```
/rewind
/usage
```